**Claude replies in a Slack guest channel but can't search the workspace**

Workspace search stays unavailable to Claude in any Slack channel that has guests, whatever Claude Tag's guest setting says, and it returns once the guests are removed. What the setting does control is whether Claude replies and with how much access. Replies limited to channel-only access come from the **Channel only** value of **How should Claude work in channels with guests**. Replies carrying everything the channel's scope grants come from a value reserved for organization Owners, named **Full access**.